**Q: I clicked "Connect to GitHub" on the Browse tab of the marketplace dialog on claude.ai and signed in. I still can't add the plugin marketplace from our self-hosted GitHub Enterprise Server. Shouldn't that sign-in have covered it?**

No. The "Connect to GitHub" option on the Browse tab signs you in to github.com, and that grants no access to repositories on GitHub Enterprise Server (GHES). The dialog also doesn't point to the GitHub Enterprise connect flow, so you have to go there yourself.

On claude.ai/code, open the repository picker and choose the connect option for your GHES instance. Once your GitHub Enterprise account is connected to Claude, return to your user settings and add the marketplace again. GHES support for Claude Code is available on Team and Enterprise plans.